A reconciliation specialist is hunting for outgoing transfers that are still pending and have no matching transfer on the other side. He wants one link that shows only those.

The tres-ledger-link skill in the TRES Finance plugin for Claude Code documents the TRES Finance ledger URL parameters he needs. `transactionView` takes `readyPending` (the default), `onlyReady`, `onlyPending` or `onlyDeleted`. `missingCounterMatchedTransfers` takes `all` (the default), `false` for items that have a counter transfer, or `true` for items with no counter transfer. `balanceFactor` takes `1` for inflow or `-1` for outflow, typically as a single value. A fourth parameter, `transactionType`, takes any of `isManual` and `onlyPlug`, though his request does not call for it.

```
?transactionView=onlyPending&missingCounterMatchedTransfers=true&balanceFactor=-1
```